**Claude Code and Claude Desktop versions for auto mode**

Claude Code 2.1.345 and Claude Desktop 19.9903.1 are the minimum versions that Anthropic names for continuing to use auto mode after February 16, 2027. Later releases of either product also qualify. Anthropic gave these numbers in its December 18, 2026 deprecation notice, which explained that auto mode will require server-side safety checks from that February date and that client-side checks will stop working.